Depending on which of six lawyers picks up a research request, the business teams at Kwame's company get six different-looking memos. Kwame, who leads the legal department, has just finished a memo in Claude Cowork that came out the way he wants.

He can save that run as a skill of his own, a reusable version of the workflow with his practices and expertise built in. In the same task he writes:

```
Make what we've done in this task so far into a skill called /research-memo, with my house format, citation style, and jurisdictions built in.
```

After a few minutes of conversation, /research-memo runs with his standards from then on. Kwame then shares the skill with his teammates, so every memo reads the same way and requesters get a consistent first draft no matter who picks up the question.